**Turning a familiar procedure into instructions**

A researcher who wants Claude to carry out the customary way of picking candidate genes can dictate each action in order. For a screen on primary cilia (antenna-like structures on cells), that means telling Claude to search recent review papers on their formation in human cells, list the genes those papers mention, and rank them by how many papers mention each. The final instruction asks for the top 15 in a table, every gene with a one-line reason and a citation. In Claude Academy's AI Fluency for Scientists (beta), this is called giving Claude the steps.